**I've added a worker to my Managed Agents lead's roster. Where do I say when it should hand work off, and what about requests with a huge number of questions?**

The delegation policy belongs in the lead's `system` prompt, with the worker mentioned by name. In Claude Managed Agents (beta), a research lead whose worker is named "Web researcher" can begin its prompt this way (Python SDK):

```python
system="Plan the work. Delegate each independent, reading-heavy question to Web researcher, one self-contained task per spawn, several in parallel. When there are more questions than a few spawns can cover, start a workflow run that gives each to Web researcher.",
```

A spawn starts the worker in its own thread, with one self-contained task, and several can run at once. Past a few spawns, the lead is told to switch to a workflow run, which handles many-piece work better than a roster.